The IDC Business Value Solution Brief for Claude Code, sponsored by Anthropic, covered how four U.S. organizations divided work between Claude Code and their staff. The organizations gave Claude Code more of the routine work of the software development life cycle (SDLC). They kept product direction, prioritization, compliance decisions, and other critical work with their employees. IDC named product direction, prioritization, and compliance among the areas where human judgment still matters most.